After a long weekend, Mei wants her daily summary to cover three days. The `/standup` command in her team's Claude Code mod always reports on one day, and a colleague suggested adding separate commands for two days, three days and a week.

One command is enough. In a mod's `command.run` hook, the function that runs when a user invokes the command, `e.args` holds the text typed after the command name. Running `/standup 3` gives `e.args` the value `3`. When nothing follows the name, `e.args` is an empty string, so a JavaScript `||` fallback supplies the default:

```javascript
on('command.run', { command: 'standup' }, async ($, e) => {
  return { text: 'Summary for the last ' + (e.args || '1') + ' day(s): ...' }
})
```

With this hook, `/standup 3` returns `Summary for the last 3 day(s): ...`, and a bare `/standup` reports on 1 day.